Because a prospect has not yet become a client, Anthropic's Claude for Financial Advisors plugin keeps CRM changes on hold during intake until the advisor gives an explicit go-ahead. Finding the prospect's existing contact does not loosen this: changing even one field on it counts as a write that needs the advisor's yes. Creating a new contact and attaching the intake documents wait on that same approval. The rule appears in the CRM step (Step 5) of the plugin's prospect-intake skill.